An organization that wants to set up Anthropic's desktop Claude app for enterprise use, beyond simply installing it, has a supported route: Claude Desktop offers enterprise configuration. Installing the app, deploying it on Windows or macOS, and configuring it for an enterprise are handled as distinct subjects in the Claude Help Center. For the last of these, the article to open is "Enterprise configuration."